**Shift handoff note: Argo CD MCP tunnel, wrong ID, correction in progress**

*Context.* Our Claude Enterprise MCP tunnel install was first set up with the wrong tunnel ID. The setup component stores the domain and ID at its first run and can't check the domain, so we are following the correction procedure, and its steps must stay in order. We deploy with Argo CD, so we use the Helm instructions wherever Argo CD has none of its own. Those commands assume `values.yaml` and the name `mcp-tunnel`, which match our install.

*Done so far.*

1. Automated sync is off. It went off before any edit, because it deploys each edit immediately.
2. The earlier `setup.skip` value is recorded, and `setup.skip` is now `false`.
3. An Owner read the values on the correct tunnel's page, and `tunnel.id` is edited. The Owner confirmed that `tunnel.domain` already matched. Nothing is deployed.
4. Our connect token isn't on the correct tunnel's page, so the Owner gave us one from there.

*Your next step.* Record the old Secret's name from `tunnel.connectTokenSecret` before changing it. Then store the new token in a new Secret:

```bash
(
  printf 'Connect token: '; read -rs TOKEN; echo
  [ -n "$TOKEN" ] && printf %s "$TOKEN" |
    kubectl -n mcp-tunnel create secret generic "tunnel-connect-$(date +%Y%m%d%H%M)" \
      --from-file=connect-token=/dev/stdin
)
```

The Secret's name is `tunnel-connect-` followed by a timestamp, and the token sits under the key `connect-token`. Copy the name that `kubectl` prints into `tunnel.connectTokenSecret`.

*After that.* The correct tunnel has to trust our certificate authority (CA) before the corrected value is deployed.